On one engagement by Anthropic's forward deployed engineers (FDEs), the data used for agent evals contained customer PII, and Anthropic agreed to handle it only inside the customer's network. Obtaining such data in the first place frequently takes help from engineering teams, who set up staging or UAT environments that produce time-stamped replicas of backend data automatically. Both points appear in "Don't let infrastructure slow down your agent build," which Anthropic published on December 14, 2026.